If you keep several Claude Code plugin folders together with a marketplace file and want to load them for one session, you can leave that file in place. Point `--plugin-dir` at the parent folder using Claude Code v2.1.281 or later. One condition applies: the `.claude-plugin/` directory containing `marketplace.json` must not also contain a `plugin.json`. The marketplace file has no effect on the session, because it goes unread and triggers no installs or enables.